Setups with more than one firewall get a specific instruction on the Claude marketplace page of a Palo Alto Networks plugin: "For multi-firewall setups use the CLI mode". The pointer that follows leads to github.com/apius-tech/Palo-MCP on GitHub. This guidance belongs to PanOS MCP, which controls PA-Series firewalls and Panorama with AI.